**Cost-plausibility screen: the two conditions for exclusion**

The cost-plausibility screen moves a Claude model tier out of the model × effort grid and into the above-grid extension only when two conditions both hold. First, no projection within the documented error band brings the tier's low-effort cell under the medium-effort cell of the next tier down. Second, no measured or reported token-economy evidence, meaning evidence of fewer tokens spent per task, suggests that the tier closes that gap in this workload's regime.